A millwright looking through old tickets for a failed pump notices the same sentence, word for word, on a compressor, a saw and a conveyor from different manufacturers. He doubts it says anything about his pump.

The breakdown-diagnosis skill in Anthropic's Claude for Manufacturing plugin reaches the same view through its template check, which groups close-out notes (technicians' free-text notes on work orders) by exact text. Identical text on assets of different makes is a template: a default the technician clicked, not an observation about this machine. The skill does not hide such a note. It is shown with the label "same text on N assets — not specific to this machine" and may be mentioned as a fleet-wide pattern. It is never cited as this machine's evidence for any candidate cause, so it cannot support a diagnosis of the pump.